The score in a team's plugin test job dropped, yet nobody had touched the plugin. The engineer on call can't tell whether the plugin regressed or a different model is now doing the work.

`claude plugin eval` in Claude Code (v2.1.269 or later) uses two models. `--model <model>` picks the one for the agent under test; unset, it falls back to each case's `model`, then `ANTHROPIC_MODEL` if set, then Claude Code's default. `--judge-model <model>` picks the one that scores `llm` and `baseline` graders, the pass/fail checks decided by a model, and defaults to the model for background tasks.

Pinning `--model` in CI keeps a model rollout from looking like a plugin regression, and pinning both keeps scores comparable over time:

```bash
claude plugin eval . --model claude-sonnet-5 --judge-model claude-haiku-4-5
```